**Controlling which members a Plugin is for**

Deciding who an organization-owned Plugin is meant for, whether the entire organization or a single RBAC (role-based access control) Group, is done in the Claude API on `/v1/organizations/plugins/{plugin_id}/installation_settings/{target}`. A POST there creates or changes the setting, and a DELETE takes away the Plugin's own setting. Sending GET to `/v1/organizations/plugins/{plugin_id}/installation_settings` shows the existing ones, with the most recently created at the top. These records are called the Plugin's installation settings.